# Scenario: one click, a pop-up and a download

Claude, working through the Claude API's browser use tool (`browser_toolset_20260801`), clicks "Get the brochure". The page reacts by opening a thank-you tab and starting a file download. The application has to fit both side effects into its answer to that single `left_click` call.

The vehicle is the `browser_state` content block: a `tabs` array describing what is open, plus an optional `state_changes` array for side effects. Claude sees only text that the API renders from the block, and it addresses tabs by `tab_id`.

For the pop-up, still open when the call completes, the block looks like this:

```json
{
  "type": "browser_state",
  "tabs": [
    { "tab_id": "tab-1", "title": "Brochures", "url": "https://example.com/brochures", "active": true },
    { "tab_id": "tab-2", "title": "Thanks", "url": "https://example.com/thanks" }
  ],
  "state_changes": [{ "type": "tab_opened", "tab_id": "tab-2" }]
}
```

`tab-2` is named twice on purpose, since every `tab_opened` identifier must also be present in `tabs`.

The download event joins that same `state_changes` array. A second block isn't an option, because a `tool_result` holds one at most. The API turns the download entry into text, quoting and escaping its `url`, `path` and `error` as it does tab titles. Those values remain untrusted after escaping.

Some variations change the answer:

- **The click fails.** The result has `is_error: true`, and such a result never carries the block.
- **The click has no side effects.** `state_changes` is omitted, as an empty array is rejected. With no tab state to report at all, the whole block is omitted.
- **The page spawns many pop-ups.** One block can list up to 100 tabs and 200 state changes.
- **The pop-up has an odd title.** Each `title` and `url` is capped at 4,096 characters, with no newlines, other control characters, or Unicode line or paragraph separators.